Botify MCP covers action as well as analysis, according to its Claude marketplace listing. After looking at their GEO and SEO data, users are told to act on it in three ways. They draft page optimizations in Claude, they deploy those optimizations from Botify, and they automate recurring work with AI workflows. Drafting and deployment therefore happen in different products.